**Our company runs Claude Desktop against its own model provider. I'd already allowed a connector tool, and lately it runs during planning with no prompt. Is it skipping checks?**

No, it still goes through a check. Claude Code 2.1.359 (January 5, 2027) improved auto mode in Claude Desktop for organizations that use their own provider or server. In a plan that Claude starts, connector tools you had already allowed began running after auto mode's check, without showing you a prompt. What went away is the prompt, while auto mode's check remains in front of the call.

The change was described for a narrow case: auto mode, Claude Desktop, an organization's own provider or server, a plan started by Claude, and tools that were already allowed.